**Design note: link fields in our model registry**

Our internal registry keeps one record for each Claude model that a team calls. This note explains why each record stores links to Anthropic's pages beside the copied values, using Claude Opus 5.5 (`claude-opus-5-5` on the Claude API) as the example.

*Lifecycle link.* The record currently says "Active (legacy), retirement not sooner than September 22, 2027." A copied status is only as fresh as its last edit, so the field links to Claude Platform's "Model deprecations" page, https://platform.claude.com/docs/en/about-claude/model-deprecations. Because it lists status and retirement commitments for all Claude models, every record shares this one URL.

*Naming link.* Engineers who fill in the ID field ask how an ID, an alias, and a pinned snapshot each work. We don't paraphrase the rules in the registry. The field's help text sends them to "Model IDs and versioning," https://platform.claude.com/docs/en/about-claude/models/model-ids-and-versions, where Anthropic explains them. This URL is also common to all records.

*Safety link.* This one is specific to the model. For Claude Opus 5.5 it is the system card, https://www.anthropic.com/claude-opus-5-5-system-card, which documents that model's safety evaluations and deployment decisions.

*A validation rule.* An early draft record had the Claude Opus 5.5 system prompt page in the safety field. That page is a different document: it shows the prompt that Claude Opus 5.5 uses on claude.ai and the Claude apps, whereas safety evaluations are the system card's subject. The form now rejects any safety link whose path contains `system-prompts`, and the field label reads "system card (safety evaluations, deployment decisions)."